**Decision guide: which Dx Winforms skill matches the task?**

The Dx Winforms plugin from DevExpress, available in the Claude marketplace, divides DevExpress WinForms work into skills. The following cases map a few common tasks to the skill that addresses them.

If the task is arranging controls on a form, the relevant skill is devexpress-winforms-layout, which deals with form layout and docking controls. Its coverage of LayoutControl includes three layout modes (free, flow and table), groups, tabbed groups, size constraints and runtime customization.

When the form needs a menu in accordion style, look to devexpress-winforms-accordion. It concerns DevExpress.XtraBars.Navigation.AccordionControl, distributed in the DevExpress.Win.Navigation NuGet package, and explains how to create an accordion menu and populate it.

For a chat interface backed by an AI model, devexpress-winforms-ai-chat is the match. This AI agent skill is about the AIChatControl and walks through NuGet setup, the change to the project SDK, registering an AI client for OpenAI, Azure OpenAI or Ollama, adding the control to a form, and streaming.

Should the goal be plotting data, the charts skill, devexpress-winforms-charts, applies. It describes DevExpress.XtraCharts.ChartControl, the Chart Control used for 2D and 3D data visualization, together with data binding and the hierarchy that runs through ChartControl, Diagram, Series and SeriesView.